Typed support for the field `"status": "running"` on a `tool_result`, and for the `wait_20261101` entry in `tools`, isn't guaranteed in whatever SDK a project already has installed. Those two shapes are how an application on the Claude Messages API leaves a slow custom tool call open and lets Claude wait for it, a feature called async tools that works on Claude Opus 4.8 and newer models. The types for both are in the latest version of the Anthropic SDK, which is the version to use.